For a warehouse scheduling agent, Dmitri is adding a maintenance button that wipes a mistaken entry from the agent's memory history. He assumed the call would come back empty and planned a second request to find out what the entry had been about.

The Claude API's beta Redact a Memory Version endpoint, `POST /v1/memory_stores/{memory_store_id}/memory_versions/{memory_version_id}/redact`, does return a body: a `BetaManagedAgentsMemoryVersion` object. That object is one entry in a memory's history, and it records a single change along with who made it. It describes one version, not the whole memory or the whole store.

Dmitri parses the response as that object. The example 200 response includes `operation` for the change, `created_by` for who made it, and `memory_id` for the memory it belongs to, so his button can show those values straight from the reply.